**Q: Our IT team wants to control access to MCP servers from one place, through the company sign-on system. I thought Client Credentials was the extension for that. Is it?**

The one you want is a different extension, Enterprise-Managed Authorization. In the Model Context Protocol (MCP), it provides centralized access control via an enterprise identity provider (IdP), and its identifier is `io.modelcontextprotocol/enterprise-managed-authorization`. OAuth Client Credentials serves another purpose: machine-to-machine auth without interactive user login.

Enterprise-Managed Authorization is opt-in, so a client uses it only if the client and the server both declare it in the `extensions` field of their capabilities. Support for it is tracked separately from the core MCP authorization features, and the extension's specification and the `modelcontextprotocol/ext-auth` GitHub repository give the latest implementation status.